# Four Myths About Images and Preserved Thinking

With preserved thinking on the Claude API, a replayed `thinking` block is checked against the conversation that preceded it, images and documents included. Several common beliefs about that check are wrong.

**Myth: a signed URL that rotates always invalidates thinking.**
The comparison is on bytes, and the URL string is not what gets compared. A freshly signed link that serves identical content passes. The diagnosis of pattern `image_url_resigned`, kind `media_content_changed`, appears when the block itself changed or when the bytes no longer match the first fetch.

**Myth: shrinking an old image is harmless because the picture is still there.**
Downsizing an image from an earlier turn counts as an edit, as does deleting it or swapping in a placeholder. The pattern is `media_stripped`, with kind `blocks_removed` or `blocks_modified`. Resizing belongs at ingestion, before the image is first sent, and a `file_id` is only for bytes that would otherwise drift.

**Myth: only the client can remove old images.**
An image returned inside the `tool_result` of the tool that produced it can be cleared by server-side context editing. The feature is `clear_tool_uses_20250919`, available under the beta `context-management-2025-06-27`, and it is also the route for clearing old tool results in general. No client-side strip is needed for those images.

**Myth: a carefully written media cap avoids the break.**
Some apps cannot avoid limiting the media in user turns. The recommended form strips deterministically down to the cap minus some headroom. That form limits the damage without removing it, because each time the conversation crosses the cap the strip is still an edit.